A warehouse analyst, Greta, pasted in the URL of a server her company's engineers built so that Claude could use it. While its app was open, she noticed the word "Unverified" and wondered whether something had broken.

The marking reflects how the connector got there. A connector that a user adds personally is a Custom connector in Claude, and Anthropic hasn't reviewed it. While a Custom connector's MCP App is open, Claude can mark the connector **Unverified**. By contrast, connectors listed in the Connectors Directory carry a review label: a checkmark for Verified, or Community for those screened but not reviewed in depth. Since no Anthropic review stands behind a Custom connector, Greta should use it only if she trusts the people running the server, and check the permission scopes it requests during authentication.